**Connected path versus CSV path in the seo-ai-visibility catalog refresh**

The seo-ai-visibility skill in Anthropic's small-business plugin can refresh a store's catalog in two ways. Shopify and Wix are the connected paths, where the refresh applies directly to the store. A store on neither platform uses the CSV path: Claude asks for the product export, which most platforms offer, and returns a corrected file for import.

| Aspect | Shopify or Wix | Neither platform |
|---|---|---|
| How changes reach the store | Applied directly | The owner imports a corrected CSV |
| Scoring | Title, description, image alt text, and SEO title and description, each pass or fail | Same |
| Order of work | By revenue or units sold over the last 90 days | Same |
| Review | Batches of 20 to 25, each approved | Same batching in the review |

Only the first row differs. The catalog refresh reference puts it this way: "Same scoring, same revenue ordering, same batching in the review. The only difference is the owner clicks import."

Because the owner has work to do on the CSV path, Claude is told to state the steps plainly. The wording given for this is: "Export your products to CSV, send me the file, and I'll send back a version with the titles, descriptions, alt text, and SEO fields rewritten. You import it and check the first few before letting it run."

That message names the four kinds of content Claude rewrites, and it asks the owner to inspect the first few products before allowing the rest of the import to proceed.